**SEP-2549 and its dependence on removing sessions**

SEP-2549 is the Model Context Protocol (MCP) proposal that specifies an explicit invalidation signal for cached lists: a server-advertised TTL (time to live) plus `notifications/*/list_changed`. According to SEP-2567, created 2026-03-11, that caching model is sound only if a list does not also vary per session. Lists that are a function solely of the server deployment and the authenticated principal can be cached by clients and invalidated on the signal. Removing sessions, as SEP-2567 does, makes the model safe.